**In what sequence do I take down the old release of self-hosted Claude Managed Agents on Kubernetes? We deploy through a GitOps-style tool, if that matters.**

It matters. With a tool such as Argo CD, turn off automated sync before you stop anything, because sync can undo your changes and restart what you stopped. Then work in this order:

1. Stop clients from sending messages and let running sessions finish.
2. Gracefully stop each session of any workers outside the sandbox chart.
3. In every environment, stop the dispatcher, which manages sandboxes, and delete the sandbox pods.
4. Stop the servers last.

Automated sync stays off until two things are true: everything runs again, and the tool's source matches what you deployed.